`desktopHome`, a Claude Desktop setting for third-party (3P) deployments, received a new default in a breaking change in v4.16336.0 (2026-11-03). When unset, it was to read as `standard` at launches after 12:00 PM PT on November 10, 2026, even where `chatSessionRetentionDays` is set. New conversations that are Cowork tasks are deleted according to `coworkSessionRetentionDays`, not `chatSessionRetentionDays`, so both retention settings should be set.